Returned cars at a rental desk get a short damage note, and a C# developer wants Claude to rewrite each note politely for the customer. She defines a small data type for the note between her imports and the line that creates the client. The compiler answers with CS8803, which means top-level statements must precede type declarations.

A `Program.cs` that calls the Claude API through the Anthropic C# SDK with top-level statements has a fixed order. The `using` statements come first, the top-level statements follow, and every `record`, `class` or `struct` goes at the end of the file. A record above `var client = new AnthropicClient()` will not compile.

```csharp
using System;
using Anthropic;
using Anthropic.Models.Messages;

var client = new AnthropicClient();
var note = new DamageNote("Scratch on rear bumper");

var message = await client.Messages.Create(new MessageCreateParams
{
    Model = "claude-opus-5-6",
    MaxTokens = 1024,
    Messages = [ new UserMessageParam { Content = "Rewrite politely: " + note.Text } ],
});
Console.WriteLine(message);

record DamageNote(string Text);
```